**Rejected Auto mode review requests**

The Auto mode review is a check that Claude Desktop on third-party (3P) asks the model provider for through the LLM gateway. When the gateway, or the provider behind it, rejects the requests that ask for this review, every Auto mode turn fails while new Code sessions in **Manual** mode still work. The built-in safety check doesn't take over after such errors. The messages shown for failed turns mention neither Auto mode nor **Server-side Auto mode checks**.